**Subagent tools in Claude Code 2.1.359**

Subagents saw two changes to their tools in Claude Code 2.1.359, released January 5, 2027. Whether a subagent gets the task-tracking tools came to depend on the subagent's own model instead of the session's model. The second change concerned subagents that use the organization's MCP server in place of their own: a `tools` list naming some of that server's tools now restricts the subagent to the ones named.